# How to launch the MCP Inspector and connect it to a Python MCP server

The MCP Inspector is the browser-based testing tool that comes with the Python SDK for the Model Context Protocol (MCP). The interface steps below apply to version 2 of the inspector.

**Before you begin**

Two things must be in place. Your project's Python environment has to be activated, and the project's README gives the exact command for doing so. You also need Node.js, at version 22.19 or later.

**Steps**

1. With the environment active, run the following command, where `mcp_server.py` is your server file:

   ```
   mcp dev mcp_server.py
   ```

2. Read the command's output. It starts the inspector and prints a local URL that begins with `http://127.0.0.1:6274`.

3. If the inspector does not open by itself, paste that URL into your browser. Copy all of it, since `http://127.0.0.1:6274` is only how it begins.

4. Find the card for your server and turn on its switch. This is the first action to take in the interface, because it starts the server and connects to it.

5. Watch the status on screen, which changes from "Disconnected" to "Connected".

6. Look for three tabs named Tools, Prompts, and Resources. In version 2 they appear only after the connection is made, so they are absent until step 4 is done.

At this point the inspector is connected and you can begin testing the server.